**`UserRights/LogOnAsService` for Claude Desktop**

`UserRights/LogOnAsService` is a setting in Microsoft's UserRights Policy CSP. With Intune or another MDM, it is where you grant the **Log on as a service** right to `NT VIRTUAL MACHINE\Virtual Machines`, the group under which Claude Desktop's virtual machine runs on Windows. Write the group as its SID with a leading asterisk:

```
*S-1-5-83-0
```

Microsoft lists the setting for Windows 11, version 22H2 with KB5053657 and later, and for Windows 11, version 24H2 and later.